After years of growth, a food-delivery company has dozens of Claude Enterprise teams, and its cleanup script tries to spot the hand-made ones by checking whether a name looks informal. The guess is often wrong.

The Compliance API records each group's origin outright. Group records from `GET /v1/compliance/groups` include a `source_type` field. The value `direct` marks a group created manually through claude.ai. The value `scim` marks one synced from an external identity provider through SCIM (System for Cross-domain Identity Management).

```json
{
  "id": "rbac_group_01P9qRsTuVwXyZa2BcDeFgHjK",
  "name": "Engineering",
  "description": "Engineering team members",
  "source_type": "scim",
  "roles": ["rbac_role_01N2pQrS8tUvWxYz5AbCdEfGh"],
  "created_at": "2025-06-01T10:00:00Z",
  "updated_at": "2025-06-15T14:30:00Z"
}
```

This record came from the identity provider, so the script skips it and reports only groups whose `source_type` is `direct`. Listing groups takes a Compliance Access Key with the `read:compliance_org_data` scope.